For a wedding-speech helper written in Ruby, the plan is simple: a best man types a few memories, then watches a draft toast build up on screen. The developer knows how to ask Claude for a complete reply and is unsure what a request for piece-by-piece delivery should look like.

The Anthropic Ruby SDK handles this with `client.messages.stream`, which takes the usual Claude API message parameters and returns a stream object. The model goes in as a Ruby symbol, `max_tokens` is a number, and `messages` is an array of hashes with `role` and `content`:

```ruby
stream = client.messages.stream(
  model: :"claude-opus-5-6",
  max_tokens: 64000,
  messages: [{ role: "user", content: "Write a toast for Sam and Priya" }]
)
```

The colon before the quoted name in `:"claude-opus-5-6"` is what makes it a symbol. Passing `stream: true` to `client.messages.create` is no substitute, since that raises `ArgumentError`.